`claude-opus-5`, written with no prefix, is the model ID of Claude Opus 5 on five platforms:

- Claude API
- Claude Platform on AWS
- Microsoft Foundry
- Claude Models on Google Cloud (Google managed)
- Claude Models on Google Cloud (Anthropic managed)

Amazon Bedrock is the exception, with `anthropic.claude-opus-5` and, for bedrock-runtime, `global.anthropic.claude-opus-5`. Claude Platform on AWS is a separate platform from Amazon Bedrock and takes the unprefixed ID.